An architect at a logistics firm has spent months trying out an agent that sorts shipment queries. The prototype works, her company runs on Azure, and her manager now wants to know when real users will have it. She needs guidance aimed at that step, since introductory material no longer helps her.

"Claude in Microsoft Foundry: Building agents for production" is written for someone in her position. It is a webinar on claude.com, offered on demand. Its stated audience is developers and architects who are past the experimentation stage and ready to move a Claude-powered agent into production on Azure. The session focuses on building for production, and its featured speakers are Caroline Matthews of Applied AI at Anthropic and Keiji Kanazawa, a Principal PM at Microsoft.